On her first week as IT administrator at a design agency, Amara learns that the administrator key she inherited cannot be used for her Claude organization's federated access settings. Her question is where the right credential comes from.

The Federation endpoints of the Claude API, which manage federation issuers, federation rules and the workspaces of those rules, require an OAuth access token with the `org:admin` scope. There are two ways to get that token. The first is a command:

```
ant auth login --scope org:admin
```

The second is a workload identity federation (WIF) rule. A token from either route meets the requirement, provided that it has the `org:admin` scope. Amara's inherited credential is an Admin API key, and these beta organization endpoints do not accept Admin API keys, so she runs the command before making her first call.